Each morning Omar's phone buzzes twice for approval when he connects Claude Desktop on his Windows PC to his company's server, and again when he opens a terminal. His password is requested only once, so he suspects a bug.

The behavior comes from how SSH remote sessions sign in with the OpenSSH client on Windows. The device signs in at least twice for each connection or reconnection, and once more for each terminal. Claude Desktop repeats a typed password or key passphrase for the other sign-ins of that connection, which explains the single password prompt.

A host that asks for a one-time code, a push approval, or a security key touch asks again at each sign-in. Omar should expect to answer every one of those prompts.